When Anthropic has verified the identity of a plugin's developer, the Claude plugin marketplace shows that plugin in the Verified developer tier. The label is defined in terms of the developer's identity. One listing that holds this tier is the SingleStore plugin for Claude Code, whose marketplace page shows "Verified" as its developer tier and names SingleStore as its maker.